**I'm 17 and learning to build MCP servers. Can I use the official MCP Registry? What are the requirements?**

Not yet: the Terms of Service for the official MCP (Model Context Protocol) Registry require you to be at least 18 to access or use it.

Once you meet the age limit, further conditions apply. You must not be legally barred from using the Registry, and you must log in through a method the Registry maintainers approve, which may involve software owned by third parties. Your use has to comply with applicable law and third-party rights, including rules on import or export of data or software, privacy and intellectual property. You also may not use the Registry, its servers or its data to encourage or promote illegal activity or the violation of third-party rights or terms of service.